**Q: New to Managed Agents here. I already have an agent, so what does a "deployment" add?**

A deployment is a configured instance of your agent. It ties the agent to everything it needs to run autonomously: an environment (the container configuration for its sessions), credentials, the initial events sent to each session right after creation, and optionally a schedule. You create one with the Claude API's beta `POST /v1/deployments` endpoint, which returns a `BetaManagedAgentsDeployment` object with `type: "deployment"` and its own `id`. A minimal request body looks like this:

```json
{
  "name": "Weekly report",
  "agent": "YOUR_AGENT_ID",
  "environment_id": "YOUR_ENVIRONMENT_ID",
  "initial_events": [
    {
      "type": "user.message",
      "content": [{"type": "text", "text": "Write this week's report."}]
    }
  ]
}
```

The agent has to exist and must not be archived.